The `Me` object is a record in Common Room that provides a user's profile, role and "My Segments". In the partner-built Common Room plugin, hosted in the `anthropics/knowledge-work-plugins` repository, every skill that scopes to a user's territory fetches the `Me` object automatically. Because of this, the skills' queries default to that user's territory. The plugin documents the details in `references/me-context.md`.